**`"*"` or no matcher for dynamically watched files?**

*For the Claude Code FileChanged group that handles paths returned through `watchPaths`, I put `"matcher": "*"`. Same as leaving it out, surely?*

Not quite. Both forms match every watched file, but they differ in their effect on the watch list. A FileChanged matcher does double duty: it filters which hook groups run, and its value is registered as literal filenames to watch. Claude Code treats `"*"` like any other value, so it adds a file literally named `*` to the list.

An omitted matcher matches all watched files and contributes nothing to the watch list, which makes it the right choice for the group that processes dynamic paths. Since it names no file, something else must seed the watcher, such as a SessionStart hook returning `watchPaths`.